Prompted output shape and the effort parameter are the two tools for shortening Claude API output, and each handles a different kind. Specifying the exact output shape in the prompt, ideally with an example, shortens the visible response. Effort (`output_config.effort`, on models that expose it) shortens reasoning, and it trades capability for cost. `max_tokens`, the cap on response length, is not the tool for trimming reasoning: the model never sees it, and hitting it cuts the response off mid-thought.